To check the network policy of an Anthropic Cloud environment from Terraform, look at which of two policy types applies. One, `unrestricted`, has no attributes in its schema. The other, `limited`, reports a host list and two Boolean permissions, named `allowed_hosts`, `allow_mcp_servers` and `allow_package_managers`. The Anthropic Terraform provider's `anthropic_beta_environments` data source places both types under `items.config.cloud.networking`.